**Troubleshooting model access in Claude Desktop on 3P**

Claude Desktop on 3P is Claude Desktop running on a cloud provider. These entries are for admins.

**Symptom: a user in two groups sees fewer models than expected.**
Model lists from different policies are not combined. A user in several groups gets the list from the highest-ranked of their policies that sets one. Check which of the user's policies set a list and how they rank. The models that the user needs must be in the list that wins.

**Symptom: a user removed from the console can still reach models at the provider.**
Sessions on a cloud provider authenticate against that provider, and the provider's access policies govern them. Removing a user from the console does not end their access to the provider. End it in the provider's access policies.

**Symptom: a model left off the app's list is still reachable on AWS.**
The model lists in Claude Desktop on 3P and Claude Code set only what users can pick in those apps. Hard limits belong at the provider. On AWS, the fix depends on whether the model has been used yet:

| Situation | Control |
|---|---|
| Blocking a model from the start | Deny `bedrock:InvokeModel` with an IAM policy or a service control policy |
| Blocking a model that is already in use | Deny all Bedrock actions on that model's ARN (its AWS resource identifier) |

Both controls apply at AWS, outside the app.